**If I put a wrong event name in an organization webhook subscription, is it silently ignored? I'm worried a typo would leave us subscribed to nothing.**

It isn't ignored. For organization webhooks, in beta on the Claude API, `enabled_events` is the list of event types an endpoint receives. When that list contains a type that organization webhook endpoints don't accept, the request returns a `400`.

The error message lists the accepted types, so you can compare your spelling against it and resend. For example, `external_key.failed` and `external_key.recovered` are valid names for encryption key events. When you resend an update, include every type you want, because `enabled_events` replaces the endpoint's whole list.